An OpenSearch domain endpoint is an example of an AWS host that Claude Tag can't reach through a federated connection. Agent Proxy, which signs the request with the role's credentials, expects the region as the last label before `amazonaws.com`. A host that exists only with the region before the service name doesn't fit that form. The admin should contact Anthropic and provide the hostname.